Deleting a project in the new projects experience can leave a session behind, and that leftover may show no project reference, just like a session that was never in a project. The Claude Enterprise Compliance API's remote session list can give both cases a `null` in `claude_project_id`. Where the field has a value, code should accept two forms: `chan_` IDs from the new projects experience and `claude_proj_` IDs for claude.ai projects.